**Programmatic access and manual credentials for MCP tunnel setup**

Programmatic access and manual credentials are the two ways to authenticate setup of an MCP tunnel on Claude Platform, the research preview that connects a workspace to private Model Context Protocol servers. Programmatic access works through Workload Identity Federation and fits when you have an OIDC identity provider, such as a Kubernetes cluster, cloud IAM, or SPIFFE. Manual credentials, which are static credentials you supply yourself, fit when no such provider exists or when you're testing.